Every time a new client project starts, an agency's technical lead sets up a separate area for it by hand, with a label, a color and some tags. He wants one command he can put in a script.

The Claude API's beta Create Workspace endpoint does this with a `POST` to `/v1/organizations/workspaces`:

```bash
curl https://api.anthropic.com/v1/organizations/workspaces \
    -H 'Content-Type: application/json' \
    -H 'anthropic-version: 2026-10-21' \
    -H "Authorization: Bearer $ANTHROPIC_API_KEY" \
    -d '{
          "name": "Workspace Name",
          "display_color": "#6C5BB9",
          "external_key_id": "ekey_01SDCCSbTxrXDpWc1phhtcfK",
          "tags": {
            "env": "prod",
            "team": "platform"
          },
          "user_profile_id": "uprof_01SDCCSbTxrXDpWc1phhtcfK"
        }'
```

Two fields deserve care before he copies this. The optional `external_key_id` names a customer-managed encryption key (CMEK) configuration, requires CMEK to be enabled for the organization, and is write-once: an attached key cannot be detached or replaced. If the Workspace has a user profile, every inference request through it must name that profile. Tag keys may not begin with `anthropic`.